**I run IT for a team that's considering Cowork. Does Anthropic's intro webinar show it doing anything concrete, or is it all big-picture talk?**

It includes concrete material. Anthropic's on-demand webinar "The Future of AI at Work: Introducing Cowork" features live demos of multi-step workflows, and the named examples include research synthesis, document creation and data extraction. Anthropic bills these as tangible use cases drawn from real workflows. For someone in your role, the webinar also has a getting-started portion that offers practical guidance for admins and teams on rolling out Cowork. The broader topics, such as why Cowork exists and what agentic AI looks like, sit alongside these demos and the rollout advice.